Videos on slides let decks in Claude Desktop on third-party (3P) play videos from YouTube, Vimeo, Loom, and Google Drive. The feature requires version 20.3155.0 or later and is on by default, except in Claude for Government. A user pastes the video's link onto a slide to add it. The player loads directly from the video's site, so the device must be able to reach the hosts of that site.